**`mcp_servers`, `metadata` and `output_config` in batch `params`**

These three optional fields belong to the `params` of a request on the Claude API beta endpoint `POST /v1/messages/batches`. `mcp_servers` is an array of the MCP (Model Context Protocol) servers to be used in that request, limited to 20 items. `metadata` is an object describing metadata about the request. `output_config` carries configuration options for the model's output, for example the output format.